**Decision guide: where to look when a Claude Enterprise depth signal is low**

The common adoption signals in Claude Enterprise analytics are either breadth signals or depth signals. Breadth concerns how many members use Claude and whether usage is taking hold, while depth concerns how much members rely on it. Start by classifying the low number, since each kind of problem lives in a different place. If the number is about how many members are active or returning, it is a breadth matter. If it is one of the three signals below, it is a depth matter.

| Depth signal | What it reveals | What to examine when it is low |
|---|---|---|
| Chats per active member | How much each active member relies on Claude | Fit |
| Skills and/or projects in use | Whether work is compounding into workflows that others reuse | Governance posture |
| Connector use | Which of your tools matter, and how much Claude acts inside them | Connector scope |

Each row leads to a specific question.

- **When active members chat little,** ask whether the surfaces and connectors that the group has match the group's workflows.
- **When few skills or projects are in use,** ask whether your governance posture is letting transformative work spread.
- **When connectors see little use,** ask whether the scope you set for them allows connectors to create value in members' workflows.

Connectors appear in two of these questions, with different meanings. Under chats per active member, the issue is whether a group's connectors match the way it works. Under connector use, the issue is what your connector scope permits those connectors to contribute.